The zero-argument form of `anthropic.NewClient` is the default way to build a client in the Anthropic Go SDK, including for Claude Managed Agents. It resolves credentials from the environment, so no key appears in the code. The credential can be the `ANTHROPIC_API_KEY` variable, the `ANTHROPIC_AUTH_TOKEN` variable, or a profile set up with `ant auth login`. For local development, this form is preferred over a hardcoded key.

```go
client := anthropic.NewClient()
ctx := context.Background()
```